**Reference sheet: matching a research question to a ToolUniverse workflow**

With the ToolUniverse desktop extension installed in the Claude Desktop App, Claude can chain scientific databases and models into workflows. The starting point of a study indicates which workflow to request.

**Starting from a disease.** Ask for a target-to-candidate workflow, as with hypercholesterolemia. Disease-target associations come from the OpenTargets API, protein structures from RCSB PDB and molecular interaction data from ChEMBL. Integrated ML models predict binding affinities, and the workflow yields research hypotheses. Candidates can be ranked by predicted binding and ADMET tradeoffs, where ADMET means absorption, distribution, metabolism, excretion and toxicity.

**Starting from genetic associations.** Request a variant-to-gene-to-pathway workflow, such as one built on type 2 diabetes hits from genome-wide association studies. It searches the GWAS Catalog, uses Ensembl and NCBI databases to map SNPs (single-nucleotide variants) to genes, pulls Gene Ontology annotations, checks tissue-specific expression in GTEx and finds pathways in KEGG and Reactome.

**Starting from approved drugs.** Name the OpenFDA and ADMET-AI tools in the prompt, for example for FDA-approved hypertension drugs. The steps are an FDA database query, molecular descriptor calculation, pharmacokinetic prediction, structure-activity analysis and a search for potential drug repurposing opportunities.

**Starting from mass spectrometry data.** Have Claude design a proteomics workflow with the UniProt, PRIDE and KEGG tools, leading from protein identification to functional analysis and pathway mapping.

**Starting from a task you will repeat.** Ask for a reusable workflow returned as a composed tool with clear inputs and outputs. Parallel literature searches consolidated into a reproducible report are one example.